**Q: I'm an associate at a firm. I assume the litigation-legal profile won't bother me with reserve accounting or retainer terms. Right?**

Right. When the role is `firm-associate`, the cold-start-interview skill in the litigation-legal plugin (anthropics/claude-for-legal) writes what it calls a firm-world practice profile. It covers the case theory, the pivot fact (the fact the case turns on), partner review, and the seed brief, a prior brief in house style from which Claude learns citation format, structure and tone. Two groups of sections are dropped. The reserve, board-memo and ASC 450 sections belong to in-house counsel and are omitted, and so are the fee and retainer sections written for solo practitioners.